**Recommended body for `onRawDataFrameReceived`**

`onRawDataFrameReceived(YUVRawDataI420* data)` is the Zoom Windows Meeting SDK callback that receives raw video frames. The Zoom plugin's raw video capture guide recommends that it copy the frame and return immediately. It reads the width and height, copies `GetBufferLen()` bytes starting at `GetYBuffer()`, and places the copy in a queue that a separate thread processes.

```cpp
void onRawDataFrameReceived(YUVRawDataI420* data) {
    // Fast: Copy to queue and return immediately
    Frame copy;
    copy.width = data->GetStreamWidth();
    copy.height = data->GetStreamHeight();
    memcpy(copy.buffer, data->GetYBuffer(), data->GetBufferLen());
    frameQueue.enqueue(copy);  // Let separate thread process
}
```